Fatima is the IT administrator at a design studio, and she was the one who set Claude up in the studio's channels. Designers have begun pasting details from the team's other tools into messages by hand, and a project manager asked whether Claude could be adjusted to suit their workspace.

Both requests belong to Fatima's role. Whoever sets Claude Tag up for a team's channels can customize Claude Tag for the workspace and connect the team's tools to it. The Claude Academy course "Introduction to Claude Tag" lists a next resource on each topic for that person: one on customizing Claude Tag for the workspace, and one on connecting your team's tools. Fatima uses the first for the project manager's question and the second for the designers' copy-and-paste workaround.